A cloud architect whose company already keeps its services and databases with Amazon wants to see how another firm in that position added an AI model. Brex, the spend management platform, was in that position. In Anthropic's case study, Brex software engineer Jin Shao said that since Brex already hosts its services and databases on AWS, implementing Claude in Amazon Bedrock "was a natural extension that maintained our security posture." Shao named two specifics. The integration lets Brex use AWS IAM, Amazon's access management service, for access control. It also keeps all data processing within Brex's existing security boundaries, which Shao called "essential for handling sensitive financial information." The architect can read this as Brex's account of its own setup, resting on the fact that its systems were already on AWS.